**Pages of log output, and no idea what to look for**

Filling in for a colleague, a developer at a coffee roaster recreates the Docker Compose containers of the company's Claude Enterprise MCP tunnel. The terminal fills with log lines, and nothing says plainly whether the change worked.

Two logs answer that, one per container:

```bash
docker compose logs mcp-proxy
docker compose logs tunnel-client
```

Run them in the install's deployment directory. The proxy's log needs the line `mcp-proxy listening`. The tunnel client's log needs `relay authenticated`, and it must have no `at capacity` line.

Each failure has its own response. When the tunnel client's log doesn't match, look for the cause among the Tunnel client errors. When the proxy's line is missing, run `docker compose stop tunnel-client` so that the host takes no requests, correct the error, and repeat the full stop-and-recreate command.